# Uploads that never appear in the server's records

An operations analyst at a shipping broker hears that a colleague's upload to Claude was refused, yet the screening service recorded nothing. She suspects dropped requests.

The service is an Inference hooks AI security server, which returns allow or deny verdicts for a Claude Enterprise organization. File checks (beta) send it file frames, but some files never produce one:

- Anthropic can refuse a file without a frame, for example one over the organization's size limit.
- Anthropic can let a file proceed without a frame, for example one that no file check covers.
- If Anthropic has to send content and can't read the file, it sends no frame, and the **Failure handling** setting decides what happens to that file.

A missing record alone reveals neither a network fault nor the upload's outcome. The analyst can review the size limit, file check coverage, and **Failure handling** instead.